Viewers of an interactive p5.js artwork should be able to adjust any parameter and see the result in real time, then return to the defaults with a Reset button. To make that possible, no parameter may be left without a UI control: numeric values like speed, noise scale or particle count get sliders, while palette colors get color pickers. These expectations make up the Parameter Controls requirement of the algorithmic-art skill, which Claude loads from the anthropics/skills GitHub repository's `skills/algorithmic-art/SKILL.md` instructions.